**Q: My Claude tool definition already has an input schema. Isn't validating the arguments again with Pydantic just redundant work?**

The Claude Cookbook recipe on Pydantic and tool use (April 12, 2024, Python) does both on purpose. Its `save_note` tool has an `input_schema` that is sent to the Claude API, and the application code also loads Claude's tool input into Pydantic models before saving anything.

According to the recipe, defining clear Pydantic models and validating against them adds an extra layer of reliability and safety when a chatbot acts on tool calls such as saving notes. The `Note`, `Author` and `SaveNoteResponse` models ensure that the tool input and the response conform to the expected schema. For example, `Author` types the email address as `EmailStr`, and `Note` limits priority to the range 1 through 5.